# One status, two rulebooks: bare HTTP failures at `auth.claude.com`

Most Claude Platform OAuth failures name themselves in a string `error`. Some don't, and then the HTTP status is your guide. The pushed authorization request (PAR) and token endpoints follow one set of rules, and the revocation endpoint follows another. The service is in beta, so both can change.

| Status | PAR and token endpoints | Revocation endpoint |
| --- | --- | --- |
| `400` | A fault in the request | A parameter is over its length limit. Correct it, and don't retry. |
| `429` | Retry with backoff | Too many failed requests came from your IP address. Retry with backoff. |
| `500` | Retry with backoff | Processing failed. Retry with backoff, and contact support or your account team if it persists. |
| `501` | Anthropic turned the endpoint off. Don't retry. | Same cause. Don't retry, and contact support or your account team. |
| `503` | Retry with backoff | The request didn't finish. Retry with backoff, the same parameters, and a new client assertion. |

**Overrides in the middle column.** A refresh request skips the table: whatever its status, it follows the separate refresh-failure handling. For `429` and retryable `5xx` responses, wait at least as long as any `retry-after` header says, and issue the retry from your own code, since an HTTP client's automatic retries might not run. Statuses not listed, apart from other `5xx` values, count as request faults.

**Bodies.** PAR and token responses take this form on rate limiting, an outage, an unknown `grant_type`, or an overlong parameter, and might not be JSON. Revocation bodies might not be JSON either. When they are, `error` is an object.

**Partial work.** Whatever a revocation ended before its `503` stays ended. The retry completes the rest, and its `revoked_connection_ids` omits the connections ended earlier.